Several questions during setup got the reply "I'd have to ask" from a new operations lead. Now he needs to know what those missing answers will cost him and which ones to chase first.

The `onboarding` skill in the Claude for Manufacturing plugin answers with the gaps list, which it calls "the most useful output of this skill". Setup never blocks on a deferred answer, so the run completes and the missing items are collected on this list. For every item still missing, the list states three things: what the item is, which of the plugin's skills are affected, and how each one degrades.

Claude produces the list in Step 11, after the plant profile is written. It is generated from the degradation map in `reference/config-profile.md`.